A vice president of engineering at a payments startup wants an account of AI coding tools from inside a finance company, and she wants to hear from more than just programmers. Anthropic's article "How Brex improves code quality and productivity with Claude Code," dated October 30, 2025, fits that need. It draws on conversations with three employees of Brex, the intelligent finance platform: Hércules Gimenes, Software Engineering Lead on the Product AI team; Sumeet Marwaha, Head of Data & Analytics; and Andy Reed, Senior Content Designer. The three cover engineering, data and design. The article says Brex teams reported 3-4x productivity improvements with Claude Code, Anthropic's agentic coding solution. She should read that figure as the teams' own report about specific tasks, not as a measure of all work at Brex.